A freelance developer is prototyping a flashcard generator for language learners and calls Claude from a small backend. He is choosing between two individual subscriptions, Claude Max and Claude Ultra, and wants to know how much API usage each would fund for the side project every month.

Both plans include monthly credits for the Claude API, which land in a Claude Console organization linked to the plan. The amounts differ:

| Plan | Monthly API credit |
| --- | --- |
| Max | $100 USD |
| Ultra | $200 USD |

If he expects the flashcard backend to use about $80 of API calls in a month, the $100 from Max covers it. An estimate closer to $170 would exceed the Max credit but fit within the $200 that comes with Ultra. Either way, the credit renews each billing cycle, or monthly on an annual plan.